An audit script written by Devon, a systems administrator at a furniture retailer, reads the Claude settings of a Slack channel and finds several empty values. His first guess is that Claude has no value for them in that channel, or is switched off there.

That reading is mistaken for the request he made. In the beta Claude Tag API, the settings arrive as a `BetaClaudeTagSettings` object, and Devon did not pass `include_inherited`. Without it, a null setting means that the setting is not set on that settings level and is inherited. A member such as this says only that the channel stores no value of its own:

```json
{"enabled": null}
```

Devon's report should label such entries "inherited". To see values with inheritance applied, he reads the settings with `include_inherited`.